**My process never executes the agent's tools. What traces them?**

*First Managed Agents project. The API runs the tools for my agent, so the client library can't be watching them, right?*

Right. Tools that the API runs for the agent are covered by OpenTelemetry API tracing, which also covers the model requests that the agent makes during the session and the session as a whole. Anthropic SDK tracing handles the other side: requests that your own code sends, such as session events. To see those model requests and API-run tools, set up API tracing.

The answer changes when the tools run on your side. In a self-hosted sandbox, your sandbox runs them, so the tool spans come from the environment worker in the Python, TypeScript, or Go SDK instead of the API.